**Stop reasons `tool_use` and `end_turn` in the Claude Cookbook Wolfram Alpha recipe**

`tool_use` and `end_turn` are the two stop reasons printed in the Claude Cookbook recipe "Using the Wolfram Alpha LLM API as a tool with Claude" (published April 3, 2024). The recipe uses the Python `anthropic` SDK and sets its model to `claude-haiku-5-5`. In the example output, Claude's initial response to a question stopped with `tool_use` and requested the `wolfram_alpha` tool, a custom tool that queries Wolfram Alpha. Once the tool result came back, a second response stopped with `end_turn` and carried the final text answer.

```
Initial Response:
Stop Reason: tool_use
...
Response:
Stop Reason: end_turn
Content: [ContentBlock(text='So the square root of 1764 is 42.', type='text')]
```